**My MCP client already says it supports sampling. Why don't servers send it requests that include tools?**

Basic sampling support isn't enough. In the Model Context Protocol (MCP), Sampling lets servers request language model generations through the client, and tool use is a separate declaration. A client MUST declare the `sampling.tools` capability to receive tool-enabled sampling requests, and a server MUST NOT send them to a client without it. In protocol version `2026-07-28` the declaration looks like this:

```json
{
  "_meta": {
    "io.modelcontextprotocol/clientCapabilities": {
      "sampling": {
        "tools": {}
      }
    }
  }
}
```

That same version deprecates Sampling, so new implementations SHOULD NOT adopt it.